**The 44pt tap target minimum in Claude on mobile**

A minimum of 44pt for each tappable element is the mobile guideline for an MCP App shown in Claude as an inline card. Because the card spans the full width of the conversation on a mobile screen, its layout has to adjust to the narrower viewport so that users never need to scroll sideways. An inline card is the compact display mode placed directly in the chat.